An audit trail of memory changes in Claude Managed Agents covers the agent's own edits as well as the developer's. A host-side `memories.update` call leaves an immutable snapshot called a memory version (`memver_...`), and an edit the agent makes during a session leaves one too, with the new content saved to the memory store (public beta, text documents kept across sessions). On a self-hosted sandbox, the change stays invisible to other sessions until the worker syncs. This persistence applies to writes inside the store's directory, `/mnt/memory/<store-name>/`.